**Changing which workspaces a Claude API service account has**

To see a service account's workspaces in the Claude API, send `GET` to `/v1/organizations/service_accounts/{service_account_id}/workspaces`, the List Workspaces For Service Account endpoint. A `POST` to that same path attaches another workspace and is named Add Workspace To Service Account. Taking one away puts the workspace's ID in the path, `DELETE /v1/organizations/service_accounts/{service_account_id}/workspaces/{workspace_id}`, which is Remove Workspace From Service Account. An Admin API key will not be accepted for these calls, so the caller must hold an OAuth access token scoped to `org:admin`.